Hana, a data engineer, has Claude Code hand a long audit of her pipeline scripts to a helper agent with a cap on how many turns it may take. On an older version the report came back looking complete, and she couldn't tell that the helper had simply run out of turns.

Claude Code 2.1.246 changed this. A subagent, the helper agent that a session delegates work to, can have a `maxTurns` limit. When a subagent stops at that limit, it now returns its output marked as partial instead of appearing finished. The result also carries a hint that the subagent can be continued via `SendMessage`.

On 2.1.246, Hana's audit arrives labeled as partial if the limit cut it short, and the hint points to `SendMessage` as the way to continue that subagent.